Two requests land on the desk of Hamid, who administers Claude Desktop for a marketing agency. One manager wants the skills that staff write for themselves to be scanned. Another asks whether projects can be allowed or disallowed centrally.

Claude Desktop v4.4212.0, released on 2026-10-29, added a boolean managed configuration key for each. `skillScanningEnabled`, which shipped as Beta, is described as "Scan user-created skills". `projectsEnabled` is described as "Allow projects". Those names are the MDM keys for plist or registry deployment. In JSON, for a local file or bootstrap remote configuration, both go under `workspace`:

```json
{
  "workspace": {
    "skillScanningEnabled": true,
    "projectsEnabled": true
  }
}
```

Hamid notes in his reply to the first manager that skill scanning was released as a beta setting.